Rotate Tunnel Token (`POST /v1/tunnels/{tunnel_id}/rotate_token`) in the Claude API's Tunnels API invalidates the tunnel's current connector token for new connections only. Connections that were established before the rotation are not severed. The endpoint returns a fresh token value, which a connector needs if it is restarted afterward. The Tunnels API is in research preview, requires the `anthropic-beta: mcp-tunnels-2026-06-22` header, and may change without a deprecation period.